A developer testing end-customer attribution might send a Claude request with an ID, see it succeed, and conclude that the ID matched a profile in their Anthropic organization. That conclusion is unsafe on two platforms: Claude Models on Google Cloud (Google managed) and Amazon Bedrock. On both, a request succeeding gives no confirmation that the user profile ID corresponds to one of your user profiles.